For a wall monitor in a research lab, a graduate student wants to display agent sessions that are working or being rescheduled, and hide the rest. His draft makes one request for each state and merges the answers.

One request is enough. On List Sessions (`GET /v1/sessions`) in the Claude API's Managed Agents beta, the optional `statuses[]` query parameter filters by session status. It accepts four values: `rescheduling`, `running`, `idle` and `terminated`. Repeating the parameter matches any of the statuses given, so he lists it twice:

```bash
curl -G https://api.anthropic.com/v1/sessions \
    --data-urlencode 'statuses[]=running' \
    --data-urlencode 'statuses[]=rescheduling' \
    -H 'anthropic-version: 2026-10-21' \
    -H 'anthropic-beta: managed-agents-2026-04-01' \
    -H "Authorization: Bearer $ANTHROPIC_API_KEY"
```

The response contains sessions that are either `running` or `rescheduling`. A second panel for ended work would send `statuses[]=terminated` alone.